Chat logs at a car insurance comparison broker contain surprises: a lasagna recipe request, some algebra homework, and a plea for football predictions. The prototype assistant answered all of them, and the developer's keyword blocklist keeps missing new subjects.

Anthropic's customer support agent guide treats this as a task of its own for a Claude support bot, named "conversation management." It has two parts: stay on topic, which in the guide's example is car insurance, and redirect off-topic questions back to relevant subjects. In the example interaction, when a customer asks something unrelated to insurance or cars, Claude clarifies that it does not discuss unrelated topics and steers the user back to car insurance.

The developer adds conversation management to the bot's task list, prompts Claude for that clarify-and-redirect behavior, and evaluates it using the lasagna and homework messages as test cases.